The `tiktok` and `minimal` presets of `quickdesign video subtitle`, the QuickDesign CLI's captioning command, serve different kinds of video. `tiktok` uses bold white Montserrat at size 100 with a purple highlight, bottom position and 1 word per line, and is meant for UGC (user-generated content) creator videos and vertical reels. `minimal` uses normal-weight white Inter at size 60 with no highlight, 8 words per line and animation off, and is meant for editorial, brand and professional ads.

```bash
quickdesign video subtitle ./final.mp4 \
  --style minimal \
  --language tr \
  -o ./final-tr-subbed.mp4 --wait
```